**Q: We run Claude Code through a gateway. When auto mode's safety check can't get through, will anyone be told why?**

Yes, as of Claude Code 2.1.337 (December 4, 2026). That release improved auto mode on gateways, cloud providers and self-hosted runners. When auto mode's safety check is refused, or may be blocked, either Claude or the session's error says so, and the message also says who can fix the problem.

The information can show up in either place, so read both what Claude tells you and any error that the session reports. The improvement concerned the reporting: the refusal or block still has to be fixed by whoever the message names.